**Worked example: an invoice-matching task in Claude in Chrome**

Anthropic illustrated the general availability of Claude in Chrome with a browser showing Claude's side panel, where Claude had matched three invoices to purchase orders (POs) and flagged one for review. A task of this kind shows how the announced features fit together.

1. **Handing over the task.** Suppose a user has invoices in one tab and purchase orders in another, and asks Claude to match them. Anthropic says Claude in Chrome can be given a multi-step task that runs across tabs.

2. **Reading web content.** Pages that Claude encounters can contain prompt injection, which is text planted in content to make an AI model follow someone else's instructions. Anthropic states that probes screen web content for it.

3. **Acting in the browser.** Since the general availability release, Claude can carry out browser actions on its own, where it previously needed the user's approval for each one. Before any action is performed, a safety classifier (an automated check on the proposed action) validates it.

4. **Continuing elsewhere.** The user can keep the conversation going in the Claude desktop, mobile, and web apps, for instance to discuss the flagged item.

Steps 2 and 3 rely on two distinct safeguards. The probes are separate from the classifier: they examine web content, while the classifier examines each action before Claude performs it.